The Claude API's stricter image dimension limit applies to any request that contains more than 20 images, and it restricts the width and height of each image. Computer use screenshots of 1920x1080 or smaller fit within it. Screenshots that exceed it should be resized before they are first sent. An application that prunes, meaning that it removes older screenshots from the history, can instead prune often enough to remain at 20 images or fewer.